**Q: I'm not technical at all. If I just describe in ordinary words what I want a phone bot to do, can Claude set it up on ThunderPhone for me?**

Yes, a plain-language description is the starting point that the ThunderPhone connector supports. ThunderPhone is a voice AI platform for agents that answer and place real calls, and its connector gives Claude access to your workspace there. Claude can create the agent from your description, pick a voice and the languages it speaks, attach a knowledge base, and then deploy the agent. For example, you might describe a receptionist that answers questions about your shop's opening hours, then ask Claude to create it, attach a knowledge base that holds those hours, and deploy it.